A colleague sent Amara a small MCP server written by someone outside the team and suggested she "just try it in the debugger." She figures that launching it through a testing tool keeps it walled off from her SSH keys and project files.

The MCP Inspector (v2) doesn't give her that isolation. A stdio server is a local process that the Inspector starts and talks to, and that process runs as her own user account. Whatever the Inspector is able to read, a server it launches can usually read as well. Amara should therefore treat starting an unfamiliar stdio server in the Inspector the way she would treat running any unknown program under her login: review it first, or run it under an account or on a machine where it can't reach files she cares about.